Errors become part of the record when a close packet goes out with open flags, because the packet is the final artifact an owner files or hands to an accountant. If an owner has not answered about 3 uncategorized transactions, Claude should not generate the packet just so there is something to look at. Export happens only after each flag is resolved or explicitly deferred by the owner. In Anthropic's small-business plugin, the month-end-prep skill enforces this hold at its Step 6 gate.